Claude in one of your projects may be able to access another project even though you never opened it from inside Claude Code Projects (public beta). One cause is that you allowed access to that project in Claude Duet, which extends the same access to Claude in your other projects. That extension doesn't happen if you turned off the project's **Let Claude access this project from elsewhere** setting, found in **Project settings > General**. Cross-project access applies on Pro, Max, and Ultra plans.